Four counts, Open, In progress, Done and Blocked, show where a country's international expansion project stands, alongside the date its tracker file was last updated. Below them comes a list of next priorities, each with its owner, drawn from the open items that are due earliest or have the highest dependency. Claude presents this overview right after reading the tracker, as directed by `expansion-update`, a skill of the employment-legal plugin in Anthropic's claude-for-legal GitHub repository.